Roughly 4,000 lines of system prompt, refined across three to four months, replaced a fine-tuned model at one health startup. The reason, as a Claude customer case study tells it, was that the team got better results from prompting Claude and adopting every newer release than from fine-tuning. The goal of the refinement was consistent performance for people with chronic illness, who are the users of that startup's assistant, Juno.